Claude Science is a beta feature that adds tools for scientific research to Claude. After it has been turned on, it can be used in chat on the web, desktop and mobile. A researcher points Claude at raw data and guides the analysis, and Claude cleans the data, writes and runs the code, and makes the figures for the paper. It requires a Pro, Max, Ultra, Team or Enterprise plan. Organizations with zero data retention for Claude Code can't use it in chat.